**Briefing: security and data handling in the Box Agent's document creation**

*Subject.* Box, a large North American software company whose platform securely links enterprise content with AI for file management and business process automation, added document creation to its Box Agent using Anthropic's Skills API on the Claude Platform. The points below follow Anthropic's case study on Box.

*What the capability produces.* The agent creates PowerPoint, Excel, Word and PDF files, and Box did not need a separate code-execution environment for this. Within one conversation, the same source material can come back as a slide, a spreadsheet or a written brief.

*How requests travel.* Box already sends all of its LLM requests through a production gateway responsible for logging, request counting and access control. The integration principle was to change as little as possible, so document generation uses that same gateway. The team added exactly two things: file upload on the way in and file download on the way out. Darryl Sladden, Staff Product Manager for AI at Box, said: "Everything else: the same file versioning, the same ownership. The only difference we have to talk about is those two paths."

*Contract terms.* Document creation falls under Box's existing agreement with Anthropic, which contractually ensures that customer data isn't used for training.

*Execution.* Skill code runs in short-lived containers that last only minutes.

*Review scope.* Box's security team had two new data paths to review, and no new trust boundary.